**Using both fallback styles for Claude Fable 5 in one application**

Two client instances are required when one application handles some Claude Fable 5 classifier blocks on the server and others in the client. One instance has no middleware and sends the beta `fallbacks` parameter, letting the API retry on a model such as Claude Opus 4.8. The other leaves `fallbacks` out, because the two mechanisms cannot be combined, and relies on the Anthropic SDK's refusal-fallback middleware, `BetaRefusalFallbackMiddleware` in Python.